**`retention_elapsed`** is a `reason` value in transcripts from the Claude Compliance API's local session messages endpoint (`GET /v1/compliance/apps/sessions/local/{local_session_id}/messages`). The endpoint enforces retention when a transcript is read: turns at or before the child organization's retention boundary are never returned. When a session has turns on both sides of that boundary, one leading placeholder stands in for all the earlier turns. Its `content` is empty and its `provenance` looks like this:

```json
{"type": "content_unavailable", "reason": "retention_elapsed"}
```